**Runner pods restart endlessly after one small change**

Fatima deployed Claude Code self-hosted runners on Kubernetes from the published deployment recipe, and they ran well. She then added `CLAUDE_RUNNER_USE_GIT_PROXY=1` so that Anthropic would serve git. Now each pod exits at startup, gets restarted and exits again.

The conflict is capacity, the number of sessions one runner process handles. The Kubernetes and Docker Compose recipes both use `--capacity 4`, while the Anthropic git proxy requires one session per process. Adding `--use-anthropic-git-proxy` or `CLAUDE_RUNNER_USE_GIT_PROXY=1` to either recipe without changing the capacity makes the runner exit at startup every time the orchestrator restarts it.

Fatima's fix is to set `--capacity 1` and run more replicas to regain parallelism. Self-hosted environments are in public beta on Team and Enterprise plans.